Two routes lead to a first whole-application user profile for Enterprise Frontier Safeguards (EFS) on Claude Platform, when none is approved yet. One has the Claude Console create or select the profile after you answer No with EFS selected, and the other has you create an `application` user profile and request its approval. Which route is yours turns on whether the Console posed its end-user question, something it might do as you turn on EFS for a workspace or create a workspace with EFS on.